**In the Claude TypeScript SDK I wrote `maxRetries`, so I assumed the wait tool takes `maxWaitSeconds`. Right?**

No, the two follow different conventions. `maxRetries` is a client option and is camelCase. The wait tool's fields stay snake_case, so the limit is `max_wait_seconds`:

```typescript
const client = new Anthropic({ maxRetries: 10 });

const tools: Anthropic.ToolUnion[] = [
  { type: "wait_20261101", name: "wait", max_wait_seconds: 600 },
];
```

The wait tool is one half of async tools on the Messages API, which let you answer a slow tool call at once and send its outcome later. The other half is the running result: an `Anthropic.ToolResultBlockParam` with `status: "running"`. That block can't also have `is_error`. Your own tools go in the same `Anthropic.ToolUnion[]`, with unchanged definitions.